Reconciling Claude Enterprise costs, or charging them back internally, calls for usage and cost data inside the organization's own finance tools. The surface that delivers this data programmatically is the Analytics API. A team planning such an integration has to involve a Primary Owner, since that is the role that generates the API's key.